The send-gate note, a reviewer-facing warning that the `/demand-draft` skill in Anthropic's litigation-legal plugin attaches to a demand letter draft, names three possible effects of sending. In its words, sending the letter "may constitute an attorney communication, create FRE 408 (or state-equivalent) implications, and start the clock on disputes, counterclaims, and statutes." The skill treats FRE 408 as a question of settlement-communication posture.